**The `tools/list` reply from the quickstart MCP server**

The `tools/list` response from the quickstart MCP server, a JavaScript server built on the MCP TypeScript SDK that gives Claude a `roll_dice` tool, is one server-sent event. It opens with `event: message`, and its `data` line holds a JSON-RPC result containing a `tools` array. Each entry gives a tool's `name`, `title`, `description` and `inputSchema`. The schema is shortened to `...` below:

```text
event: message
data: {"result":{"tools":[{"name":"roll_dice","title":"Roll dice","description":"Roll `count` dice with `sides` sides each. Returns each roll and the total.","inputSchema":{...},"execution":{"taskSupport":"forbidden"}}]},"jsonrpc":"2.0","id":2}
```